**Q: Official MCP extensions: how many does the support matrix cover, and which ones?**

Six. The Model Context Protocol (MCP) Extension Support Matrix, a community-maintained table of which clients support which official extension, tracks these:

1. MCP Apps, for interactive HTML interfaces shown inline in the conversation.
2. OAuth Client Credentials, for machine-to-machine auth without interactive user login.
3. Enterprise-Managed Authorization, for centralized access control through an enterprise identity provider.
4. Skills over MCP, for discovering skills and reading their instructions and supporting files.
5. Tasks, for asynchronous execution of long-running operations.
6. Events, for subscribing to upstream events delivered by poll, push or webhook.

All six are opt-in: a client uses one only when both client and server declare it in the `extensions` field of their capabilities.